Qlik is a listing in the Claude Marketplace, found at claude.com/marketplace/plugins/qlik. It connects Claude to a user's Qlik Cloud tenant so that the user can work with trusted, governed data and analytics. The listing carries the tagline "Unlock the power of your trusted data from Qlik" and offers an "Add to Claude" link.